**Seeing every plugin and skill an organization governs**

Uploaded items, items synced from a marketplace, plugins from Anthropic's default marketplaces (called Anthropic's catalogs), and whatever members created for themselves or shared all appear in a single table for a Claude Team or Enterprise organization. An Owner goes there to review them, to set availability and to add the organization's own plugins. That table is the Inventory tab of Organization settings > Plugins & skills, or the Plugins page where the settings are split into a Library group.